A technical project manager has to estimate how long it will take to wrap Zoom's dialing features in an internal library. She needs to know how many calls there are and how they cluster.

The Zoom plugin for Claude, in the repository anthropics/knowledge-work-plugins, inventories the Zoom Auto Dialer API at 14 endpoint operations across 8 path templates. An operation is one HTTP method on one path, and a path template is a URL pattern such as `/dialer/call-lists/{callListId}`. Operations outnumber templates because several methods can share a path; that one accepts GET, PATCH and DELETE.

The operations are grouped under 3 tags, the categories used to organize them. Call History & Reporting has 2 operations, Call List Management has 5, and Prospect Management has 7. Half of her library's operations will therefore deal with prospects.